At noon, a genealogy-site developer set an agent loose on linking duplicate family-tree entries and went to a conference. Nobody sent it a message. When she checked late that night, the job was unfinished and going no further.

She runs Claude Managed Agents on Claude Platform on AWS, where a session (one running piece of agent work) can operate autonomously for up to 6 hours without any user events. After 6 hours it requires reauthentication before it continues. This is one of the ways in which sessions on the AWS offering differ from first-party Claude Managed Agents.

To reauthenticate, she sends any user-role event to the session through the session event stream. No particular kind is required, as long as it carries the user role. For a job that is likely to outlast 6 unattended hours, her application should be ready to send such an event.